**Group name is null on some project analytics rows**

*I key my dashboard on `rbac_group_name` from the Claude project usage endpoint, and a few rows come back with null. Bug?*

That is expected behavior. In a Get Project Usage (`GET /v1/organizations/analytics/projects`) response, `rbac_group_name` is the resolved display name of the RBAC group, returned alongside `rbac_group_id` when name resolution is available. It is null if the group has been deleted or if its name could not be resolved. Key your dashboard on `rbac_group_id`, which remains the stable key, and treat the name as a label. The ID appears only when the request uses `group_by[]=rbac_group_id`. This Claude API endpoint is for organizations on a Claude Enterprise plan, using an API key with the `read:analytics` scope.